Claude Code can migrate a project's code to a newer Claude model, including a project that calls Claude Platform on AWS. The developer enters `/claude-api` followed by the request in plain words:

```text
/claude-api migrate this project to the latest Claude Opus model
```

This wording asks for the latest Claude Opus model as the target without spelling out a model ID.